Setting `autoModeEnabled` to `false` doesn't stop every provider review in Claude Desktop on 3P. From version 19.39161.1, the inference provider is asked to review shell commands and the sub-agents Claude starts in certain sessions, whose requests all carry a session description with details like folder paths and a user name. Claude Desktop has no setting that disables this. The sessions in question are those in the Claude tab running in Manual mode, counting scheduled task runs and chats with advanced file analysis on.